Claude Code, Anthropic's AI coding assistant, gave staff at the financial operations company Ramp a natural language interface to company data. According to Anthropic's customer story on Ramp, this interface let non-technical employees extract valuable insights directly from that data without specialized coding knowledge. The story named five areas where this happened: sales, risk, accounting, finance and recruiting.